An analyst left a logistics startup last month, yet route reports still appear every morning under her name. The administrator of the company's self-hosted Claude Managed Agents server assumed her departure had ended them.

Those reports come from scheduled deployments, agents that run at set times. When a person leaves or loses their role, their scheduled deployments keep starting sessions in their name. An administrator stops them permanently in four steps:

1. Look up the person's subject in the identity provider. It is their `sub` claim unless `subject_claim` is set to another claim.
2. List scheduled deployments with the percent-encoded subject in the `created_by_ids[]` query parameter, sending both the `managed-agents-2026-04-01` and `self-hosted-2026-12-01` betas. Without both, the server lists everyone's.
3. Check that each result names the person as its creator.
4. Archive each scheduled deployment that the person created.